**Pre-flight checklist: before your first Rate Limits API request**

Work through these items in order. The Rate Limits API returns the Claude API rate limits configured for an organization and its workspaces, and because it is part of the Admin API, access has to be settled before any code runs.

1. **Confirm Admin API access.** A company with a Claude Console organization can use the Admin API with that organization. Organizations on the claude.ai Team plan don't have the Admin API. An individual Console account can't create an Admin API key until it sets up an organization at `platform.claude.com/settings/organization`.
2. **Pick an accepted credential.** The options are a Console Admin API key, an access token with the `org:admin` scope, or a personal or service account key scoped to the organization. The last kind carries only the permissions of its user or service account. Any key scoped to one workspace, workspace keys included, won't work.
3. **Check your platform.** On Claude Models on Google Cloud (Anthropic managed), the endpoints that read limits are callable, using that platform's base URL and credentials in place of `https://api.anthropic.com` and an Admin API key.
4. **Export the key.** The SDK's default client and the CLI both take the Admin API key from `ANTHROPIC_API_KEY`.
5. **Run a smoke test** with the Python SDK:

```python
import anthropic

client = anthropic.Anthropic()

for entry in client.organization.rate_limits.list():
    models = f" ({', '.join(entry.models)})" if entry.models else ""
    print(f"{entry.group.type}{models}")
    for limit in entry.limits:
        print(f"  {limit.type}: {limit.value}")
```

The loop pulls additional pages on its own. The `if entry.models` guard is needed because that field can be null.